**When I update the domain lists on a multiagent session, when do the threads notice, and does it rewrite my subagents' lists as well?**

Each thread starts applying the new lists on its next turn. That holds for every thread in a Claude Managed Agents (beta) multiagent session after you update the idle session's tools.

The update does not rewrite what belongs to an agent in the `predefined_agents` list of `subagents`. That agent's own `allowed_domains` and `blocked_domains` for `web_search` and `web_fetch` remain as its definition had them at session creation. It is still bound by the session agent's current lists in addition to its own. Adding a host to the session's allowlist therefore won't open it for a listed agent whose own allowlist doesn't cover that host.